Every month a property manager opens Claude and pastes in the same long block of directions for turning inspection notes into a tidy report. She keeps the block in a notes app, and when she forgets a paragraph the report comes out differently.

Her saved block is a home-made version of a Skill. In Claude, Skills are folders of instructions, scripts, and resources that Claude loads dynamically to improve its performance on specialized tasks. A Skill works like an expertise package that teaches Claude to complete one specific task in a repeatable way. If her reporting method were saved as a custom Skill, Claude would invoke it automatically whenever she worked on a relevant task.

Skills are available on all Claude plans. They need Code execution and file creation enabled, because they run in Claude's secure sandboxed computing environment.